**Q: How does `/claim-chart` break a patent claim into rows, and do I get a look before it goes further?**

Step 1 of the patent workflow in the claude-for-legal `/claim-chart` skill has Claude parse the asserted independent claims into elements, which are separated by commas or semicolons and numbered `[1a]`, `[1b]`, `[1c]`. The numbering is to stay stable because, in the skill's words, "it's the chart's spine." You do get to review it. Claude is told to show you the parse and confirm it before mapping begins, on the reasoning that "A wrong parse poisons every row below it."